**Q: I turned on file checkpointing in the Claude Agent SDK and thought that was all it took. But `message.uuid` is undefined on my user messages, so I have nothing to rewind to. What's missing?**

Enabling checkpointing isn't enough to get the restore points. A restore point is the UUID of the user message that starts a turn, and those UUIDs reach your response stream only when the `replay-user-messages` option is set. An `undefined` or missing `message.uuid` means it isn't. Add it to your options.

TypeScript:

```typescript
const opts = {
  enableFileCheckpointing: true,
  extraArgs: { "replay-user-messages": null }
};
```

Python:

```python
options = ClaudeAgentOptions(
    enable_file_checkpointing=True,
    extra_args={"replay-user-messages": None},
)
```